**Claude Science desktop app: config file path? And does it need one to start?**

In the now-closed Claude Science desktop app, the file is `config.toml`, and it sits in the app's default data folder:

```
macOS and Linux:  ~/.claude-science/config.toml
Windows:          %USERPROFILE%\.claude-science\config.toml
```

This file holds the settings that administrators can deploy through device management tools. It isn't required. Each key in it is optional, so you only include the ones you want to set, and the app launches normally when the file doesn't exist at all.